Workload Identity Federation is how the setup component of Claude Platform MCP tunnels (research preview) authenticates in a Docker Compose deployment with programmatic access. As a result, running the component, for instance with `docker compose run --rm setup` to rotate the tunnel token, leaves no API token behind to revoke. Federation tokens are short-lived, 1 hour by default, and they expire automatically.